A researcher's follow-up message was refused, yet her session's sandbox is still listed. A colleague's session instead came back with empty working files. Both use the `openshell-policy/` demo in Anthropic's `claude-quickstarts` repository.

The colleague's case is expected. A reused or stopped sandbox that no longer proves inside the ceiling (the signed policy boundary), or that a stop locked down, is replaced by one with a freshly proved policy and an empty `/workspace`.

In her case `verify-sandbox` got no verdict, so it kept the sandbox and ran nothing. A prover result of `error` or `inconclusive` means `openshell-prover` is missing from PATH or timed out. `unsupported` means an unprovable rule, most often one approved by hand: she removes it with `openshell policy update`, or deletes the sandbox and loses its `/workspace`. Then `agentpolicy resume --session sesn_...` frees the stuck work item, and her next message runs.